**Where Anthropic publishes its educational courses**

Five courses on building with Claude are gathered in one place on GitHub. They range from getting an API key and streaming responses to writing production prompt evaluations and implementing tool use. Anthropic published them as its educational courses, and the repository that contains them is anthropics/courses. Five is the count that the repository's README gives as current.